# The `anthropic.content.truncated` span attribute

`anthropic.content.truncated` is an OpenTelemetry span attribute that is set to `true` when the Anthropic SDK or the Claude API shortened a span's content for being over the content limit. The limit applies in Full content mode, where spans hold prompts and responses. Request spans drop the system prompt and the earliest messages first. Tool spans drop blocks from the end of the result. Images and documents appear only as their type.